**Q: I assume a humanness score means nothing for a fully de novo binder. Does binder-gauntlet agree, and what does it do about immune risk instead?**

It agrees. Item B9 of the binder-gauntlet skill, in Anthropic's anthropics/life-sciences repository, states that "humanness" is undefined for de novo sequences. The levers it regards as computable are aggregation and epitope content.

What Claude reports depends on the tools at hand. If an HLA-II epitope predictor is available, it gives predicted epitope density against reference proteins. If none is available, immunogenicity is listed under "not checked" in the dossier. In either case, the skill says the real assessment of immunogenicity is in vitro.